A front-end lead has a Node script that scores code quality, and she wants one shortcut that hands Claude both the file under review and the script's output.

The "Simple Plugin Command" example in the command-development skill of Anthropic's plugin-dev plugin for Claude Code does this. `$1` is the first argument the user types, `@$1` references that file, and the `!` followed by backticks runs a shell command inline. `${CLAUDE_PLUGIN_ROOT}` gives a portable path to the bundled script. The file `commands/analyze.md` begins:

```markdown
---
description: Analyze code quality using plugin tools
argument-hint: [file-path]
allowed-tools: Bash(node:*), Read
---

Analyze @$1 using plugin's quality checker:

!`node ${CLAUDE_PLUGIN_ROOT}/scripts/quality-check.js $1`
```

The prompt then asks for a summary of findings, priority issues, suggested improvements and an interpretation of the code quality score. It is a single-purpose command that pairs a file reference with script execution.